Mei has a logging helper that needs the HTTP headers of each Claude reply as well as the message itself. One annotation in the helper names the class of the object that comes back, and it served both her sync scripts and her async worker. After moving the Anthropic Python SDK from 0.x to v1, that annotation no longer matches what she receives.

The feature she uses is `.with_raw_response`, as in `client.messages.with_raw_response.create(...)`. In 0.x it returned `LegacyAPIResponse` for both the sync and the async client. In v1 it returns `APIResponse` on the sync client and `AsyncAPIResponse` on the async client, the same classes that `.with_streaming_response` already used. Mei updates the helper to name the class for each client. She also checks the calls around it: `.text` and `.content` became the methods `text()` and `read()`, and reading an `AsyncAPIResponse` must be awaited.